Nadia pointed Cowork monitoring at `http://10.0.4.12:4318`, a collector inside her office network. Events from laptops arrive, but nothing comes from cloud tasks or from ordinary chats.

Cowork sessions that run in the cloud, and chats in the unified Claude experience, send OpenTelemetry events only to a collector that meets the collector requirements for cloud sessions. Monitoring is on Team and Enterprise plans. The collector must be reachable from the public internet, and the **OTLP endpoint** URL in **Organization settings > Data and privacy** must, among other requirements, start with `https://`, contain no username or password, and use a hostname that resolves in public DNS only to public IP addresses.

Nadia can put a reverse proxy listening on port 443 in front of the collector, enter a URL like `https://collector.example.com`, and require authentication through **OTLP headers**.